Making the preview workflow of Anthropic's archived riv2025-long-horizon-coding-agent-demo repository usable in a new deployment takes two edits, according to its LEARNINGS.md. Bucket names for S3, the CloudFront domain and the distribution ID need no change, since `deploy-preview.yml` already read them correctly through `${{ vars.* }}`. The region and the CDK stack name do need one. The literal `AWS_REGION: us-east-1` becomes:

```yaml
AWS_REGION: ${{ vars.AWS_REGION }}
```

The stack flag becomes `--stack-name ${{ vars.APP_CDK_STACK_NAME }}`, which depends on creating a new repository variable called `APP_CDK_STACK_NAME`.